**How do I pull my own MCP proposal out of consideration?**

Ask for it to be withdrawn. A Model Context Protocol (MCP) Specification Enhancement Proposal (SEP) is withdrawn at its author's request, and either you as the author or the SEP's sponsor sets the status to `withdrawn`. The sponsor is the Maintainer or Core Maintainer who acts on the sponsoring group's behalf and normally handles status changes, so `withdrawn` is a status that the author is also listed as able to set.

It differs from two other statuses. `rejected` means that the Core Maintainers declined the SEP, and `dormant` means that it had no sponsor after 180 days and its pull request was closed.